A university press office builds an internal headline-suggestion tool, and its developer has an idea for skipping a logging system. Claude traffic already produces objects in the team's own bucket, so a nightly script could parse them into a usage report.

The script won't work on those objects. In a workspace with Enterprise Frontier Safeguards (EFS), in beta on Claude Platform, the **Sealed Safety Data storage** setting determines where Anthropic sends Sealed Safety Data: prompts, responses, and model reasoning, encrypted in Anthropic's format. Your team can't read Sealed Safety Data, even when it sits in a bucket that you own. Selecting a bucket there is still required, since the Claude Console can't create an EFS workspace without one.

Readable material comes from a different setting. **Safety Case and Transcript storage** sets where Anthropic sends Transcripts and Safety Cases for your team to read, and the same bucket can be selected there.